**Q: I'm porting a TypeScript agent to the Python Agent SDK. My plugin check used `message.plugins` on the init message. Does that carry over as is?**

The idea carries over, but the access pattern changes. In the Python Agent SDK you import `SystemMessage` from `claude_agent_sdk`, identify the system initialization message with `isinstance` plus a `subtype` of `"init"`, and read the values from `message.data`:

```python
import asyncio
from claude_agent_sdk import query, ClaudeAgentOptions, SystemMessage


async def main():
    async for message in query(
        prompt="Hello",
        options=ClaudeAgentOptions(
            plugins=[{"type": "local", "path": "./my-plugin"}]
        ),
    ):
        if isinstance(message, SystemMessage) and message.subtype == "init":
            print("Plugins:", message.data.get("plugins"))
            print("Skills:", message.data.get("skills"))
            print("Commands:", message.data.get("slash_commands"))


asyncio.run(main())
```

A plugin that loaded successfully shows up under `"plugins"` with its name and path.